A wedding planner wants Claude to handle vendor checklists her way, but she worries that building an add-on will mean wading through folder names and settings she does not understand.

The create-cowork-plugin skill, which guides plugin building in Claude Cowork and lives in Anthropic's knowledge-work-plugins repository, addresses this with a rule it labels "Nontechnical output". The instruction to Claude reads: "Keep all user-facing conversation in plain language." Claude is told not to expose implementation details such as file paths, directory structures or schema fields unless the user asks, and to "Frame everything in terms of what the plugin will do."

For the planner, the conversation is meant to concern what the plugin will do with her vendor checklists rather than where a manifest file sits. The condition leaves the details available: if she asks about paths or fields, the restriction on showing them no longer applies.